**Getting started with Skills on Claude.ai**

Claude.ai users get three starting steps in Anthropic's "Skills explained" guide of March 5, 2026. The first is to enable Skills in Settings → Features. The second is to create a first project at claude.ai/projects. The third is to try combining project knowledge with Skills on the next analysis task. Skills are folders of instructions, scripts and resources that Claude loads when relevant, and Projects hold background knowledge for an initiative.